An entry box found at (52, 18) inside a crop that began at (50, 120) on the page image has entry_x0 = 102 and entry_top = 138 in the full image. The crop's starting position is added to the position measured within it, following `full_x = crop_x + crop_offset_x` and `full_y = crop_y + crop_offset_y`. This conversion and its example come from the zoom refinement step for visually estimating PDF form fields in FORMS.md, part of the pdf skill in Anthropic's anthropics/skills repository.